Thirty days is the window for recovering a Zoom Video SDK recording's metadata from trash after it was deleted in the Zoom web portal; restoring it in that time brings playback back. Once the window closes, the metadata is gone for good and the portal can no longer play the recording. The media files survive in the customer's S3 bucket throughout, since the portal manages metadata only. This applies to BYOS (Bring Your Own Storage) recordings, for which the Zoom plugin for Claude advises using APIs to get full control.